**A tutoring solver makes slips: what to change first**

Mistakes from an agent that solves problems one by one on Claude Managed Agents (beta) are addressed inside that agent, not by adding graders. It may lack a document or tool, which should be provided. Its `system` prompt can tell it to verify its work before answering. It can also be given more effort than the model's default, though on Claude Fable 5.2 and Claude Mythos 5.2 going past `high` needs a measured gain. That last setting is written as `model: {"id": ..., "effort": ...}`.